# How to Start and Stop the Zoom Video SDK on Linux

The Zoom Video SDK for Linux is a C++ library built around one main interface, `IZoomVideoSDK`. These steps follow the Linux API reference in the video-sdk skill of the partner-built Zoom plugin, kept in the anthropics/knowledge-work-plugins repository.

1. **Fill in `ZoomVideoSDKInitParams`.** The `domain` field is required and takes `"https://zoom.us"`. Logging is controlled by `enableLog` and `logFilePrefix`. Set `enableIndirectRawdata` for indirect raw data access. The `extendParams` pointer leads to a `ZoomVideoSDKExtendParams` struct, which includes `speakerTestFilePath`.
2. **Choose raw data memory modes.** Video, share and audio each have their own field of type `ZoomVideoSDKRawDataMemoryMode`: `videoRawDataMemoryMode`, `shareRawDataMemoryMode` and `audioRawDataMemoryMode`.
3. **Call `initialize`.** It takes the struct by reference and returns `ZoomVideoSDKErrors`.
4. **Register for events.** Pass an `IZoomVideoSDKDelegate*`, the event callback interface, to `addListener`.
5. **Join.** `joinSession(ZoomVideoSDKSessionContext& params)` returns an `IZoomVideoSDKSession*`. `getSessionInfo()` returns the same pointer type, and `isInSession()` returns a bool.
6. **Shut down.** `leaveSession(bool end)` returns `ZoomVideoSDKErrors`, `removeListener` unregisters the delegate, and `cleanup()` also returns `ZoomVideoSDKErrors`.

```cpp
void run(IZoomVideoSDK* sdk, IZoomVideoSDKDelegate* listener,
         ZoomVideoSDKSessionContext& context, bool end) {
    ZoomVideoSDKInitParams params;
    params.domain = "https://zoom.us";
    params.enableLog = true;
    ZoomVideoSDKErrors err = sdk->initialize(params);

    sdk->addListener(listener);
    IZoomVideoSDKSession* session = sdk->joinSession(context);

    if (sdk->isInSession()) {
        sdk->leaveSession(end);
    }
    sdk->removeListener(listener);
    sdk->cleanup();
}
```